**The `ant` CLI and structured outputs**

The `ant` CLI accepts a YAML request body for `ant messages create`, and that body can ask for structured outputs, which make Claude's response follow a JSON schema. It contains `model`, `max_tokens`, `messages`, and an `output_config.format` block with `type: json_schema` and the `schema`. A `<<'YAML'` heredoc is one way to supply it.

```bash
ant messages create <<'YAML'
model: claude-opus-5-6
max_tokens: 1024
messages:
  - role: user
    content: Extract the product from "Two desk lamps were returned."
output_config:
  format:
    type: json_schema
    schema:
      type: object
      properties:
        product: {type: string}
      required: [product]
      additionalProperties: false
YAML
```